**I assumed the whole point of the privilege-log-review skill was to resolve the tricky entries so our lawyers don't have to. Have I got that right?**

It's the reverse. The privilege-log-review skill, part of the litigation-legal plugin in Anthropic's claude-for-legal repository, starts from the idea that a privilege log holds three kinds of entries: those that are obviously privileged, those that obviously are not, and those that need thought. Its stated purpose is to sort the first two kinds so that the attorney's time goes entirely to the third. The tricky entries are exactly what it leaves for a lawyer, flagged for review, because it is built to make no close calls.